**An end to pasting tickets into the terminal**

Every morning Liam copies a Jira ticket, a Slack thread, and a few database rows into Claude Code so that Claude has the background for a bug fix. He would like Claude to reach those systems itself.

MCP, the Model Context Protocol, exists for this purpose. It is an open standard for connecting AI tools to external data sources and services. Programs called MCP servers give Claude new tools over that protocol, covering Slack, Jira, databases, browsers, and hundreds of other integrations.

Liam would add MCP servers for the systems he keeps copying from. In Claude Code he can do that with `claude mcp add`, in `.mcp.json`, through a plugin, or as a claude.ai connector. Claude then has tools for those services in place of pasted text.